Orientation to a clinic's practice areas differs from a course in legal doctrine, and new law clinic students get only the first from their plugin onboarding. Teaching substantive law is named outright as something the walkthrough leaves out. The limit belongs to `/ramp`, the skill that introduces students to clinic procedures and tools in the legal-clinic plugin of Anthropic's claude-for-legal repository.